A craft brewery's part-time developer needs a record of what happened on a possibly breached server before anything gets shut off. Docker Compose runs the stack there for the MCP tunnel in Claude Enterprise that reaches the keg-tracking tool.

The log-saving step of the compromise response runs in the install's deployment directory:

```bash
(umask 077; docker compose logs --timestamps > ~/tunnel-logs.txt)
```

Other projects may have come from the same directory, and `docker compose ls -a` shows them. Each one needs the command repeated with `-p <name>` before `logs` and with another file name:

```bash
(umask 077; docker compose -p <name> logs --timestamps > ~/tunnel-logs-2.txt)
```

The limit for this step is 1 minute. The files can hold sensitive data, so they are copied to a safe system without delaying the stop of the stack, which follows once the Owner has archived the tunnel.